**One classifier or many: taxonomic trees in Claude ticket routing**

A ticket classifier on the Claude API assigns each support ticket an intent, meaning a category that describes what the customer needs. In the simplest design, a single prompt lists every intent and illustrates each with examples. That design scales poorly. Each added class calls for more examples, and the prompt can become unwieldy. At 20 or more intent categories, a hierarchical classification system built from a mixture of classifiers is worth considering.

Construction has two stages. First, the intents are organized as a taxonomic tree, in which broad categories branch into narrower ones. Second, a series of classifiers is created at every level of that tree. The result is cascading routing: the answer at one level decides which classifier sees the ticket at the next.

Consider this example tree:

| Top-level category | Intents handled by its sub-classifier |
|---|---|
| Technical Issues | Software Installation, Hardware Troubleshooting, Network Connectivity, and others |
| Billing Questions | Invoice Clarification, Payment Processing, Refund Requests |
| General Inquiries | Product Information, Order Status, Partnership Opportunities, and others |

A customer writes, "Line three on my invoice makes no sense." The top-level classifier has only three categories to weigh, and the fitting one is Billing Questions. The billing sub-classifier then chooses among its own three intents, where Invoice Clarification fits.

Because each parent path can have its own prompt, the billing prompt can concentrate on billing distinctions and the technical prompt on technical ones. This targeting can improve accuracy and give customer requests more nuanced handling. The price is time: passing a ticket through multiple classifiers can increase latency. For that reason Anthropic recommends implementing the hierarchy with its fastest model, Haiku.